Stairwell's security platform is enhanced by Claude in three key ways, according to Anthropic's case study of the cybersecurity company. In Threat Analysis, security analysts use Claude to convert detailed technical reports about suspicious file behaviors into clear, actionable summaries. In Code Intelligence, the team uses Claude for internal code generation and codebase search. In Security Reporting, Claude transforms raw security data into accessible reports.